**Does a rejected threaded request use tokens or alter the thread?**

No tokens are used and the stored conversation isn't modified when the Claude Messages API rejects a message thread request with a thread error code, because the rejection happens ahead of any model work. Message threads are a beta (header `message-threads-2026-08-12`) that lets later requests send only new messages. The codes covered by this behavior are `thread_unsupported_request`, `thread_continue_in_flight`, `thread_already_continued` and `thread_fingerprint_mismatch`, all with status 400, plus `thread_not_found` with status 404.